Tool withdrawal under preserved thinking on the Claude API happens by reference. The definition stays in the `tools` array, never removed, and an appended `role: "system"` message with a `tool_removal` block (beta `mid-conversation-tool-changes-2026-07-01`) announces that the tool is gone. On models such as Claude Fable 5.2, this keeps the tool set that earlier `thinking` blocks were signed against unchanged. Should a call to the withdrawn tool still arrive, the application returns an ordinary "not available" error.